**Practice problem: a script error in the middle of a browser turn**

**Setup.** An application handles Claude API browser use calls itself, using Claude Haiku 5.5 and this `tools` entry, which enables the default-off member tool `javascript_exec`:

```json
{"type": "browser_toolset_20260801", "configs": {"javascript_exec": {"enabled": true}}}
```

In a single turn Claude calls `navigate`, `javascript_exec` and `read_page`. The script throws an error.

**Questions**

1. May the application run the three calls at the same time to save a few seconds?
2. What happens to `read_page`?
3. How many `tool_result` blocks go back, and what if one is omitted?
4. The team later wants this browser to log in to an account first. What changes?

**Solutions**

1. No. Calls in a turn are executed in the order Claude issued them.
2. It is never run. Execution stops at the failure. The `javascript_exec` call is answered with `is_error: true` and a description of the error, and `read_page` is answered with `is_error: true` and the exact text `Not executed: an earlier action in this turn failed.`
3. Three, one per call, all in the next `user` message and each echoing `"toolset_name": "browser"`. Omitting any of them, the skipped call included, gets the next request rejected.
4. `javascript_exec` has to be switched off for that session. It executes with the page's full privileges and is meant only for sessions that hold no credentials. Removing the `configs` map restores the default. Even in a credential-free session, the member should be on only when the application's executor (the code performing the actions) implements it and the task needs it.